**Duplicate tool names in a Claude Messages API conversation**

A tool that is made available within the `messages` of a Claude Messages API request cannot take a name that certain other available tools already hold. The clash arises in two cases: the existing holder of the name is a tool of a different kind, or it belongs to a different MCP (Model Context Protocol) server. In either case the API rejects the request with status 400 and the error code `tool_name_conflict`.